**Limiting where web fetch gets its URLs (Claude Messages API)**

A request to the Claude Messages API can control which sources feed the set of URLs that web fetch is allowed to fetch. User input is switched on or off through the key `user_input`, which is either `all` or `none`. Tool results pass through two filters, each of which can be `all`, `none`, `only` (the named tools' results alone) or `except` (everything but the named tools' results). A filter can name only tools that the request declares in `tools[]`. These keys, each a tagged variant, belong to the object `WebFetchURLSources`.